A human resources manager at a private foster care agency keeps losing good staff and suspects the daily tools are part of the reason. Anthropic's case study on Binti, a child welfare technology company that builds on Claude, describes the same pattern.

According to the case study, the systems designed to help children often lead social workers to spend half or more of their time on administrative tasks instead of directly with children and families. It notes a nationwide shortage of social workers and says turnover is worsened by staff frustration with outdated tools. The examples it names are 70-column Excel spreadsheets, paper forms, sticky notes and 20-year-old legacy government systems. The consequences it describes are vital information slipping through the cracks, burnt-out social workers and suboptimal outcomes for children.